Input-token pricing applies to images on Claude: the estimate is visual tokens (28×28-pixel patches) times the model's price per input token. A 1000x1000 px image uses 1,296 tokens, so 1,000 of them cost about $1.30 USD on Claude Haiku 4.5, priced at $1 USD per million input tokens, and about $5.18 USD on Claude Opus 5.6, priced at $4 USD per million. At 3840x2160 px, each image uses 4,784 tokens on Claude Opus 5.6, bringing 1,000 images to about $19.14 USD.